**`claude-opus-4-6` as executor: valid advisors**

`claude-opus-4-6`, used as the request's top-level `model`, is the executor when the Claude API's beta advisor tool is attached. The tool's own `model` field selects the advisor, which supplies strategic guidance during generation. This executor accepts `claude-mythos-5-2`, `claude-fable-5-2`, `claude-mythos-5-1`, `claude-fable-5-1`, `claude-mythos-5`, `claude-fable-5`, `claude-opus-5-6`, `claude-sonnet-5-6`, `claude-opus-5-5`, `claude-opus-5`, `claude-opus-4-8`, `claude-opus-4-7`, `claude-opus-4-6`, `claude-sonnet-5-5`, `claude-sonnet-5` or `claude-haiku-5-5`. `claude-sonnet-4-6` is not among them. One accepted tool definition:

```json
{
  "type": "advisor_20260301",
  "name": "advisor",
  "model": "claude-sonnet-5"
}
```